Keeping a meeting passcode from leaking in a Zoom Meeting SDK app usually works most reliably through four measures. Meeting settings should reduce exposure, the app's own UI should not show the passcode, client-side logs should not record it, and invite UI should not be rendered if the developer controls that surface (Component View, the npm-based web integration). For requests to hide the passcode, meeting info or invite URL, the Zoom plugin's "Forum-Derived Top Questions (Meeting SDK)" reference gives this advice and also calls for separating officially supported flags and APIs from unsupported ones.